**Q: I saw `GatewayTimeoutErrorObject` in the Claude API batch result types, so I'm checking for `gateway_timeout_error`. Also, what does an internal server error show up as?**

That string won't match. In an errored Claude API Message Batch result, a `GatewayTimeoutErrorObject` has the type `timeout_error`, and its default message is "Request timeout". For the second question, look for `api_error`: that's the type of an `APIErrorObject`, whose default message is "Internal server error". The nested objects at `result.error.error` look like this with their defaults:

```json
{"type": "timeout_error", "message": "Request timeout"}
{"type": "api_error", "message": "Internal server error"}
```

Compare against the `type` values only, since the message wording can change.